**`max_jwt_lifetime_seconds` as set by the Microsoft Entra wizard tile**

`max_jwt_lifetime_seconds` is the federation issuer field that limits how long a token lifetime (`exp` minus `iat`) Anthropic accepts in a Workload Identity Federation exchange for the Claude API. When the Claude Console's **Connect workload** wizard creates the issuer through the **Microsoft Entra** tile, it sets the field to `7500`, a little over 2 hours. That is enough for Entra Workload Identity on Azure Kubernetes Service (AKS), where the Entra `client_credentials` tokens last 60 to 90 minutes by default.

```json
{ "max_jwt_lifetime_seconds": 7500 }
```